A supervising attorney is reading a protective order petition that a student prepared with AI help. To give useful comments, she needs to know how much the student wrote and how much the tool did.

The draft skill in the legal-clinic plugin, part of Anthropic's claude-for-legal repository, builds that disclosure into its output. The skill works in one of three pedagogy postures (`assist`, `guide` or `teach`), which determine how the drafting is divided between Claude and the student. Whatever the posture, Claude is told to always include this line:

"**Pedagogy mode: [assist/guide/teach]** — set by your supervisor's guide. This means I [description of what the student did vs what the skill did]."

The attorney can look for that line to see which mode applied and how the work was split.